More than 500 million professionals and more than 100 million companies (written "500M+" and "100M+") can be searched from Claude with a request in natural language, and users can also follow job changes and employment history. These claims appear on the Claude marketplace listing of ZoomInfo, and they describe what the ZoomInfo connector gives its users.